A retired teacher uses Claude for genealogy research and wants one place to decide whether it keeps track of her family tree from one conversation to the next. That place is the account switch for Claude's memory. She goes to Settings > Your Claude (or Settings > Memory in the older Settings layout) and turns on **Generate memory from chats**.

Clicking the same toggle to disable memory offers two options. Pause memory keeps existing memory but stops Claude from using it or making new memories. Reset memory permanently deletes all memories, including project memories, and cannot be undone. On Team and Enterprise plans, members can use the switch unless memory is off for their organization, and Enterprise members with a Custom role also need memory in one of their custom roles.